**The restore-point variable stays empty**

Aisha, a data analyst, scripted an agent in Python with the Claude Agent SDK to clean up her notebooks. She turned on edit tracking and tries to save an ID to roll back to, but her `checkpoint_id` variable never gets a value, so her rollback prompt never appears.

In file checkpointing, the restore point is the UUID of the user message that starts a turn. When `message.uuid` is missing or `undefined`, those checkpoint UUIDs aren't arriving in the response stream, and the cause is that the `replay-user-messages` option isn't set. Aisha adds it:

```python
options = ClaudeAgentOptions(
    enable_file_checkpointing=True,
    permission_mode="acceptEdits",
    extra_args={"replay-user-messages": None},
)
```

TypeScript projects use `extraArgs: { 'replay-user-messages': null }` in their options. With the option set, she can read `message.uuid` from the first `UserMessage` and pass it to `rewind_files()`.